A test harness at an elevator-maintenance firm reads a plugin collection's access default in Claude Enterprise, sees `not_available`, writes that same value back, and asserts that nothing happened. The assertion fails on the first run and passes afterward.

In the Plugins API, an organization marketplace whose `default_installation_preference` was never set reports `not_available` while holding no setting. Its first write through `POST /v1/organizations/plugin_marketplaces/{marketplace_id}` therefore counts as a change, even when the value is `not_available`, and a change is recorded as a `marketplace_updated` event. After that, writing the value already in place changes nothing.

The harness cannot restore the untouched state in teardown either. The field cannot be set back to `null`: a marketplace that has received a default keeps one, through the API just as in claude.ai. Teardown can only write another value, such as `not_available`.